**Worked example: one huge input versus one endless conversation**

A publisher in February 2026 had two jobs for the Claude API. They sounded alike but called for different features.

*Job A: check a 450k-token book series for continuity errors in one request.* The whole text must be visible at once, so the question is context window size. On February 5, 2026, the 1M token context window became available in beta for Claude Opus 4.6, joining Claude Sonnet 4.5 and Claude Sonnet 4. Since 450k exceeds 200k input tokens, the request fell under long context pricing at that time. Claude Sonnet 4.6 became another candidate on February 17, 2026. Anthropic released it as its latest balanced model, combining speed and intelligence for everyday tasks, with extended thinking and a 1M token context window that was then in beta. Its improved agentic search performance, achieved with fewer tokens, was not the deciding point for this job. On March 13, 2026, the 1M window left beta for Claude Opus 4.6 and Sonnet 4.6 at standard pricing.

*Job B: an editing assistant that talks with an author for months.* No single message is large, but the history keeps growing. The fit here is compaction, meaning that older context is summarized. Two forms existed:

- The compaction API summarizes on the server side for effectively infinite conversations. It launched in beta on February 5, 2026, available on Claude Opus 4.6.
- Client-side compaction, added to the Python and TypeScript SDKs on November 24, 2025, summarizes automatically when the application uses `tool_runner`.

The publisher chose the 1M window for Job A and the compaction API on Claude Opus 4.6 for Job B.